The Destination section of the daily-brief quickstart's example preferences file (in anthropics/claude-quickstarts) tells the scheduled Claude Managed Agents agent where its brief goes, how often it is posted and what it is called. It names a single Slack channel, shown here with a placeholder ID and name:

```markdown
## Destination

- Post to Slack channel `C0345678912` (#example-brief). Do not read it as a source.
- One post per weekday, titled "Daily brief, <weekday> <month> <day>".
```

The channel receives posts only, and the agent is instructed not to gather material from it.